# FAQ: living with a colors mod in the Claude Desktop app

These answers concern Claude Code mods, which are plugins with code, that recolor the Desktop app's Code tab.

**How can I tell whether the theme was refused?**
Ask Claude to run the mod's call to `makeColors`, the function that turns a few hex colors into a theme. The theme needs fixing when that call throws an error, or when an entry in its `problems` list opens with `Desktop won't paint this theme`.

**Who fixes a refused theme?**
Have Claude fix it. For a mod you installed, send the mod's author whatever Claude found.

**How do I switch off a mod that I installed?**
Open **Manage plugins** in the Desktop app and disable or uninstall the plugin. When **Manage plugins** isn't visible and you have the CLI, a marketplace plugin can be disabled or uninstalled from your shell.

**What about a mod that Claude or I wrote?**
Both are turned off by moving a directory. A mod from Claude leaves the mods folder of the session in which Claude wrote it. A mod you saved under `~/.claude/skills/`, such as `~/.claude/skills/paper/`, goes anywhere outside `~/.claude/skills/`.

**The mod is off. What comes next?**
Start a new local session in the Code tab. If colors persist, open **Settings** from the Code tab, search for `code appearance`, open the result, and select **Remove colors**.

**Why not select Remove colors straight away?**
A mod that remains on is able to apply its colors again, so turning it off comes first.